LunarCrush is a plugin listed in the Claude marketplace on claude.com. Its listing sums up the job in one line: "Add real-time social media data to your searches." To install it, a user opens the LunarCrush page in the marketplace and follows the "Add to Claude" link, which opens in a new tab.